# How to Set Up the Code w/ Claude 2026 Makers Station Projects on an M5Stack Cardputer

The Makers Station at Code w/ Claude 2026 included an activity called "Build with Claude." Each participant worked with an M5Stack Cardputer, a USB-C cable and Claude Code. The participant described what to build, and Claude wrote the code and flashed it, meaning it loaded the code onto the device. The setup has five steps.

1. **Download the project files.** They come from the GitHub repo for the Makers Station. The download holds the full suite of pre-made projects, the dependencies and the Claude Code skill.
2. **Connect the device.** Plug the Cardputer into your laptop with the USB-C cable.
3. **Open Claude Code.** Point it to the folder you downloaded in the first step.
4. **Flash the projects.** Follow the on-screen prompts to put the projects onto the Cardputer.
5. **Explore, then build.** Try the projects on the device. After that, use Claude Code to iterate on them, extend them or build something new.

These steps are an outline. For step-by-step details, read the full README in the same GitHub repo that holds the project files.